The "Let members request connectors" switch governs whether members of a Claude organization can ask owners to add a connector, and the Compliance API (`GET /v1/compliance/activities`) logs it under two different update types. The first time the switch is turned on, it sets the organization's opt-in, and the change appears as `connector_requests_opted_in`. Turning the switch off afterward, or turning it on again, is recorded as a `disabled_admin_request_types` change, in which `enable_connector` joins or leaves the list.